**How is AI Fluency for Scientists organized? I'd like to see the outline before starting.**

Claude Academy's AI Fluency for Scientists (beta) has six sections, in this order:

1. **Lay the groundwork:** plan how to collaborate with AI and what to share.
2. **Give AI the context and goals it needs:** make context persist between sessions.
3. **Build good habits for working with AI:** seven habits that apply to any AI tool.
4. **Learn to work agentically:** hand over a whole workflow and check whether to trust the result.
5. **Find the edge of Claude's evolving capabilities:** see first-hand how far AI can go today.
6. **Set benchmarks for the progress that matters to you:** measure new models on your own tasks.